**Q: Stateless mode in the MCP SDKs is an opt-in extra, right? I assumed I could keep sessions after moving my server to the sessionless protocol version.**

That no longer holds on the new version. SEP-2567 (Sessionless MCP via Explicit State Handles, created 2026-03-11, status Final) takes the SDKs' existing stateless mode, in which the server generates no session ID, and makes it the only option for Model Context Protocol servers that speak the protocol version the SEP introduces. It is a breaking change for servers that rely on protocol-level session state, with no deprecation window. A server that still depends on session-scoped state stays on the older protocol version until it has migrated to explicit handles, which are server-minted IDs such as `basket_id` passed through tool calls.